A build engineer named Tomasz read an article about running a continuous-integration on-call rotation with Claude and wants the actual materials behind it, in a form his team can inspect and edit.

Those materials are Anthropic's On-Call Kit (anthropics/oncall-kit on GitHub), the kit behind the blog post at claude.com/blog/ai-ci-cd-on-call on building a CI on-call with Claude. It contains the playbooks, the templates, and a guided setup that drafts those playbooks from a team's own incident history.

The unit Tomasz would edit is the skill. In the On-Call Kit, a skill is a markdown instruction file that tells Claude how to do one job, such as triaging an alert or writing a handoff. Teams review and change skills like code, so if Tomasz dislikes how alerts get triaged, he changes that markdown file and has it reviewed as he would any other code change.